**How to load history once and then follow new activity on Compliance API remote sessions**

Remote sessions run in the cloud, and Claude Platform's Compliance API lists them at `GET /v1/compliance/apps/sessions/remote`. Keeping a local copy current takes two kinds of request, because each sort order has a different job.

**Step 1: load the history.** List in the default order, `order_by=created_at`. This is the route to sessions that lie outside the 30-day window of the other order. Leave `updated_at` filters off these requests. Without `order_by=updated_at` they fail with a 400:

```text
updated_at filters require order_by=updated_at, which takes updated_at.gte and updated_at.gt.
```

**Step 2: poll for changes.** Switch to `order_by=updated_at` and supply a lower bound, either `updated_at.gte` or `updated_at.gt`. The bound is mandatory in this order.

```text
GET /v1/compliance/apps/sessions/remote?order_by=updated_at&updated_at.gt=<RFC 3339 timestamp>
```

**Step 3: keep the poll narrow.** Only `organization_ids[]` may accompany this order. Adding `user_ids[]`, `project_ids[]` or any other filter returns a 400 `invalid_request_error`.

**Step 4: watch the age of the bound.** On the first page, the bound must fall within the last 30 days. A poller that has been stopped for six weeks and resumes from its saved timestamp is rejected, and the message directs it to `order_by=created_at` for older sessions.

**Step 5: do not ask for a closed interval.** The endpoint offers neither `updated_at.lt` nor `updated_at.lte`, so a request for "updated between two dates" cannot be expressed with `updated_at` parameters.